**Once I know a Claude model ID supports preserved thinking, that holds everywhere I can call Claude, right?**

Not quite, because support depends on the model and the platform together. Preserved thinking determines whether Claude can use a thinking block that your code sends back from an earlier turn. Only select models have it, and each platform has its own set.

The Claude API has it for nine models. Claude Platform on AWS has it for seven, with no Claude Mythos model among them. Amazon Bedrock and Microsoft Foundry (hosted on Azure) each have it for four, and those two sets differ: Amazon Bedrock includes Claude Fable 5.1, while Microsoft Foundry (hosted on Azure) includes Claude Sonnet 5.6. Check the exact pairing of model and platform that you deploy.